Diego, a graduate student, tried an officially listed Model Context Protocol (MCP) library for a lab tool. His bug report has had no label for three weeks, the docs are thin, and every version is a pre-release. He wonders which promise was broken.

The MCP SDKs page shows the library at Tier 3 (Experimental), the level of the MCP SDK tier system for experimental, partially implemented or specialized SDKs. Tier 3 has no minimum conformance test pass rate and no timeline commitment for new protocol features. It sets no requirement for issue triage or critical bug resolution and no documentation minimum. A stable release, a dependency policy and a roadmap are not required either.

Nothing Diego saw breaks a Tier 3 requirement. For defined response times he needs Tier 2, which triages within a month, or Tier 1, which triages within 2 business days.